**Our Claude agent has a read-only mode and an edit mode. When the user flips the switch, the write tools should appear or vanish. Is tool search the right feature?**

Use mid-conversation tool changes instead. The two Claude API features differ in who decides.

Tool search is for discovery: Claude finds what it needs from a large tool library on its own. Mid-conversation tool changes are for control: your application decides the tool set has changed and states it explicitly with `tool_addition` or `tool_removal` blocks. A mode switch like yours is a typical case, as are a resource becoming available and a capability you want to revoke.

The feature is in beta (`inline-tools-2026-09-15` or `mid-conversation-tool-changes-2026-07-01`) and runs on models including Claude Opus 5.6 and Claude Sonnet 5.6, but not Claude Sonnet 5.